# How to add a plugin marketplace to Claude Code

A marketplace is a catalog of plugins, and Claude Code can install only from marketplaces that it knows about. These steps are needed only when the plugin you want isn't in Anthropic's official marketplace, such as one that a coworker published. You add each marketplace once.

**1. Run the add command.** In a session, type `/plugin marketplace add` and the source. The shorter `/plugin market` works in place of `/plugin marketplace`. In your shell, `claude plugin marketplace add` accepts the same sources.

**2. Write the source in the right form.**

```text
/plugin marketplace add your-org/plugins#v1.2.0
/plugin marketplace add https://gitlab.example.com/your-group/your-marketplace.git#v1.0.0
/plugin marketplace add ./my-marketplace
/plugin marketplace add https://example.com/marketplace.json
```

* A GitHub repository is written `owner/repo`, and a git repository on any host is written as its full clone URL. Both accept `#ref` to pin a branch or tag.
* A local source is a relative or absolute path, either to a directory holding `.claude-plugin/marketplace.json` or to the JSON file itself. Begin a relative path with `./` or `../`, since a bare `name/name` is read as a GitHub repository.
* A hosted `marketplace.json` is given by its `https://` URL.

Every URL needs its `https://` prefix, or the `git@host:path` form for SSH. Claude Code treats a bare `gitlab.example.com/your-group/your-marketplace.git` as GitHub shorthand and rejects it.

**3. Confirm.** Run `/plugin` in a session and find the marketplace on the **Marketplaces** tab.

**4. Install.** The marketplace's plugins now appear on the **Discover** tab. Install one with `/plugin install <plugin>@<marketplace>` in a session or `claude plugin install <plugin>@<marketplace>` in your shell, where `<marketplace>` is the name that the marketplace registered under.